**Where the limits on a Claude customer-managed key are set in Azure**

Under CMEK (customer-managed encryption keys) with Azure Key Vault, an organization on Claude Platform or Claude Enterprise creates a key in its own vault, grants Anthropic access, and then puts the key to use in Claude. Four separate details determine how narrow that access is.

*The application.* Anthropic connects as `anthropic-cmek-client-us`, which requests no Microsoft Graph permissions.

*The key's operations.* The creation command allows only `wrapKey` and `unwrapKey`. It runs in Bash, so portal users switch Cloud Shell to Bash first:

```bash
az keyvault key create \
  --vault-name <your-vault-name> \
  --name <your-key-name> \
  --kty oct-HSM --size 256 \
  --ops wrapKey unwrapKey \
  --tags anthropic-org-<ORGANIZATION_UUID>=true
```

This makes a 256-bit AES key, which needs a Premium vault. `<ORGANIZATION_UUID>` is the lowercase Anthropic organization ID without `org_`, and the key name must be unused in the vault. An RSA key keeps the same `--ops` and `--tags`. Only the type line changes, to `--kty RSA-HSM --size 3072` in a Premium vault or `--kty RSA --size 3072` in any vault.

*The role.* **Key Vault Crypto Service Encryption User** lets the application read the key's metadata and use the key to wrap and unwrap other keys.

*The scope.* The role is assigned on the individual key. In the portal, open the vault, select **Keys**, open the key itself, and use its **Access control (IAM)** tab, not the vault's. There, **Add > Add role assignment** leads to choosing the role and selecting `anthropic-cmek-client-us` as the member.